Controlling a remote camera in the Zoom Windows Meeting SDK takes one more navigation step than muting audio. Both tasks start from `IMeetingService`, since the SDK has developers traverse to its singletons instead of constructing them. For the camera, the Zoom plugin's singleton hierarchy guide (in Anthropic's knowledge-work-plugins repository) routes through the video controller: `IMeetingService → IMeetingVideoController → IMeetingCameraHelper`. For muting, the route ends at the first controller: `IMeetingService → IMeetingAudioController`.